**Q: My messages list with the PDF and the prompt is built. Which Python SDK call actually sends it to Claude, and what arguments should I pass?**

Call `client.messages.create`. The Claude Cookbook's PDF notebook makes the Claude API request with the Anthropic Python SDK this way:

```python
from anthropic import Anthropic

client = Anthropic()
MODEL_NAME = "claude-sonnet-5-5"

response = client.messages.create(model=MODEL_NAME, max_tokens=4096, messages=messages)
```

The notebook passes three arguments: `model` is set to `claude-sonnet-5-5`, `max_tokens` is set to 4096, and `messages` is the list holding one user message with the base64 PDF document block and the text prompt. When you read the reply, look for the text block in `response.content`, because the response can start with a thinking block.